An administrator bringing Claude to a whole organization has to work through how people sign in, how use is governed, what is spent, and how employees are enabled to use it. Claude Academy collects admin material on these four subjects, which it calls identity, governance, spend, and enablement, in one place. That collection of guides, courses, and Help Center links is the page titled "Set up and govern Claude."